**Design note: how the new version of Claude projects (beta) organizes work**

*One conversation, many threads.* In the new version of Claude projects, the whole project is a single conversation. The user states needs as they come to mind, and Claude divides the work into parallel threads that run in the cloud. Claude reports which work is done and which is waiting on the user. Closing the laptop does not stop anything; the threads keep going.

*What a thread starts with.* All threads begin with the project's instructions. Cloud threads begin with more: the project's files, repositories, and memory as well.

*Where files end up.* Context collects two kinds of files, those the user adds and those Claude produces.

*What parallel work consumes.* A project on the new version draws from the plan's usage in the same way as any other use of Claude. Several threads running at once consume that usage faster, so a request that Claude splits into simultaneous threads draws down the plan more quickly than one thread running alone.

*Who can try it.* The new version is in beta and is arriving in stages. On Pro, Max, and Ultra plans it is rolling out in chat, Cowork, and Claude Code, and anyone still without access can join the waitlist. Team and Enterprise plans also have the beta, where the organization's owners control whether it is on.